`org_limit` is a read-only Number in `items.limits` of the `anthropic_workspace_rate_limits` data source, part of the Anthropic Terraform provider. It gives, for reference, the organization-level value for the same limiter type as the element it belongs to. If the organization has no limit configured for that limiter type, `org_limit` is `null`.